# Comparison: the computer use tool and the browser use tool on the Claude Platform

Both tools let an agent operate software on a developer's behalf. They differ in what the agent can perceive and how it picks a target.

| | Computer use tool | Browser use tool |
|---|---|---|
| Input | A screenshot | A screenshot plus the structure of the page |
| How it acts | Clicks, types, and scrolls as someone at the keyboard would | Acts on a specific field or button rather than a position on screen |
| Setting | Software the agent can see, including applications never built for automation | Web applications |
| Actions per turn | Several, in the updated tool | Several, using the same multi-action turns |

**Shared ground.** A multi-action turn is one in which Claude takes several actions instead of one per model call. The updated computer use tool, released with general availability, introduced this, and Anthropic says the result is fewer calls and less time per task. The browser use tool, new with that release, is part of computer use and extends it to the web.

**The difference.** According to Anthropic, adding page structure lets agents target web elements more reliably than with pixels alone.

**A reported result.** One customer quoted by Anthropic runs agents inside healthcare and insurance systems that have no API. On the new computer use tool, the customer said, its longest claims workflow went from 32 minutes to 13, cost per task fell about 30% across every workflow it tested, and completion hit 100%, with no changes to its prompts. These are the customer's own figures for its own workflows.